Sandboxing that's turned on, and some hooks, can stop Claude Code from committing and pushing for you in VS Code and the Desktop app. You then do two things by hand: make the commit on a branch that isn't the default branch, and open the pull request. After that, rerun the command with its arguments as before. The command in question is `/ship`, which normally opens the pull request itself, and in VS Code and the Desktop app its message can say `didn't commit or push anything`.